**Design note: what a Programmatic Tool Calling agent logs**

An agent that uses Programmatic Tool Calling (PTC) on the Claude API deals with two layers: the code that Claude writes, and the tool calls which that code makes while it runs in a code execution container. The Python PTC agent in the Claude Cookbook (published November 24, 2025, model `claude-sonnet-4-6`) logs two kinds of information to keep these layers traceable.

**The container.** Claude's code runs in a container that has an identifier beginning with `container_` and a time at which it expires. After a response, the agent prints both:

```
[Container] ID: container_011CVSAwq5J4vNPi3A4P2Rwh
[Container] Expires at: 2025-11-24 05:41:33.430636+00:00
```

**Calls that originate in code.** The agent detects tool calls coming from Claude's script and writes one line for each such Tool Use block, ending in the tool's name:

```
[PTC] Tool called from code execution environment: get_custom_budget
```

Telling calls apart by origin matters because a single response can mix block types. One message in the example held six blocks: the Code Execution Result of the script that ran before, a text block, a Server Tool Use block containing new code, and three Tool Use blocks called by that new code. Those last three blocks produced three `[PTC]` lines.

The caller shows the origin of each call. In the cookbook's visualized output, the Server Tool Use block with Claude's code has an ID starting with `srvtoolu_` and the caller "direct". The blocks that the code triggered have IDs starting with `toolu_` and the caller "code execution environment".